**Q: Twelve model/effort combinations, limited eval budget, goal is a cheaper Claude app at equal quality. Do I really run all twelve?**

No, you walk the grid like a staircase. Put model tiers in rows and effort levels in columns, and fix a quality floor that a cell must clear on your eval. Enter at the highest cost-plausible new-generation tier at low effort. A pass moves you down one tier, and a fail moves you right to higher effort. The latest passing cell is the incumbent, and its cost prunes anything projected to be more expensive.

Two cells sit outside the grid. Above it is the frontier tier's low-effort cell, an extension that you probe only after a fail. Below it is your old model at low effort, which serves as the round-0 diagnostic.